Setting `stream` to `true` changes the response format of the Claude Messages API and leaves the rest of the call alone. The API answers with Server-Sent Events (SSE), a sequence of named events, rather than one JSON body. The request keeps its usual URL and its `Content-Type`, `x-api-key` and `anthropic-version` headers.

```bash
curl https://api.anthropic.com/v1/messages \
  -H "Content-Type: application/json" \
  -H "x-api-key: $ANTHROPIC_API_KEY" \
  -H "anthropic-version: 2026-10-21" \
  -d '{
    "model": "claude-opus-5-6",
    "max_tokens": 64000,
    "stream": true,
    "messages": [{"role": "user", "content": "Write a limerick about rain"}]
  }'
```